**Turning off subagent progress summaries in Claude Code**

Subagent progress summaries in Claude Code are produced by requests that write them, and a user can disable the two together. The option has existed since version 2.1.318, although the changelog listed it under 2.1.323, citing anthropics/claude-code#86879. To stop the summaries along with those requests, give the value `1` to `CLAUDE_CODE_DISABLE_AGENT_PROGRESS_SUMMARIES`.